One-line push notifications are all that a food delivery app needs from Claude Sonnet 5.6, so its developer tried to switch reasoning off in the PHP request. The API answered with a 400. A small token allowance for reasoning got the same error.

Thinking is always on for Claude Sonnet 5.6, Claude Opus 5.6 and Claude Opus 5.5. On these three models, `thinking: ['type' => 'disabled']` returns a 400 at every effort level, and so does a thinking budget (`budgetTokens`). Two forms are valid in the Anthropic PHP SDK, and they are equivalent:

```php
// Either leave the thinking: argument out of messages->create(...), or send:
thinking: ['type' => 'adaptive'],
```

Adaptive means that Claude decides dynamically when and how much to think. To influence how deep it goes for short notifications, the developer sets the effort through the `outputConfig:` argument.